OpenAI SDK compatibility is Anthropic's layer for testing the Claude API with an official OpenAI SDK. It is available on every Claude model, and the Claude API offers it through the Messages API for all models, with stable status. The `model` field takes a Claude model name such as `claude-opus-5-6` or `claude-sonnet-4-6`. Its main purpose is testing and comparing model capabilities; for most use cases it is not considered a long-term or production-ready solution.